**Stop method name in Ruby, PHP and the CLI?**

*Porting a self-hosted Managed Agents "stop session" button across several internal tools. Just need the spellings.*

Every form below calls `POST /v1/environments/{environment_id}/work/{work_id}/stop`, the beta endpoint that asks a self-hosted Claude Managed Agents worker to shut down one session:

| Client | Call |
| --- | --- |
| Ruby, Python, TypeScript | `client.beta.environments.work.stop()` |
| PHP | `$client->beta->environments->work->stop()` |
| `ant` CLI | `ant beta:environments:work stop` |
| Go, C# | `client.Beta.Environments.Work.Stop()` |
| Java, Rust | `client.beta().environments().work().stop()` |

Run these from operations tooling outside the worker host, authenticated with your organization API key. Unless you force the stop, the work item passes through `stopping` before it becomes `stopped`.